**The `refusal` type on `session.status_idle`**

`refusal` is the type that marks a refused turn in Claude Managed Agents (beta). Look for it on the `session.status_idle` event, in either `stop_details` or `stop_reason`, and treat the turn as refused if either one has it. Detection has a limit: a refusal that gives no details can look like an ordinary end of turn. In Python, for an `event` read from the session's stream:

```python
if event.type == "session.status_idle":
    refused = bool(
        (event.stop_details and event.stop_details.type == "refusal")
        or (event.stop_reason and event.stop_reason.type == "refusal")
    )
```